"I keep pressing the right arrow, and nothing slides over. The selection just jumps to something else." Aiko, a freelance event planner, is lining up three invitation drafts side by side in Claude Design.

The arrow keys do different jobs depending on where she is. A design is a canvas of artboards, and each artboard holds layers such as text and images. Aiko has gone inside an artboard. There the arrow keys, with or without Shift, only move her to the next or previous layer and never move the layer itself.

To shift a whole artboard, she presses Escape to leave it. With an artboard selected (Space on its title), the arrow keys move it one pixel at a time, or 10 pixels with Shift. These keys are the same on Mac and Windows. Moving a single layer takes Option (Alt on Windows) plus an arrow key.